Creating, archiving or deleting an agent session on the Claude API platform each produces a compliance activity, which `GET /v1/compliance/activities` returns in its paginated list. The session involved is always identified, because a `session_id` string such as "session_01HX..." is required on these activities. Creation is reported as `platform_agent_session_created`, archiving as `platform_agent_session_archived`, and deletion as `platform_agent_session_deleted`. These three are not the only agent session types in the feed, which also covers events such as attaching a resource to a session.